**Checkpoint coverage decides the `events FILE` exit status**

`axt-verify events FILE` waits up to a minute when it checks held events against the Access Transparency transparency log (beta). What happens at the end of the wait depends on whether a checkpoint, the log's signed commitment to its entries, covers the event's index. If the latest checkpoint already covered the index when the check started and no inclusion proof was served in time, the exit status is `1`. If no published checkpoint covered the index within the wait, the exit status is `3`.